**Why the Anthropic Terraform provider is acting in the default workspace**

Finding the Anthropic Terraform provider at work in the organization's default workspace can be explained by the credential. A login falls back to the default workspace when no workspace was chosen at sign-in, and uses the chosen one otherwise. Logins whose sole scope is `org:admin` are excluded, since they have no workspace. The fallback doesn't apply to a workspace-scoped Developer API key, whose own scope fixes the workspace where it acts.